Which requests can lose earlier reasoning because of the status of the account that generated it? The answer is any request addressed to Claude Haiku 5.5, Claude Sonnet 5.5 or 5.6, Claude Opus 5, 5.5, or 5.6, or a Claude Fable or Claude Mythos model. For those models, the Claude API may leave out a thinking block (the reasoning your code sends back) when a different account created it and has fallen out of good standing. Such a drop never fails the call. This is the rule for blocks from an account that isn't in good standing.